Verification is the fourth phase in the orchestration process of the deployment-orchestrator agent, an example from the sample `enterprise-devops` plugin in Anthropic's claude-plugins-official repository. It comes after Execution, the phase in which services are deployed. Its four steps are to run smoke tests, validate service integration, check performance metrics and confirm deployment success.